**Q: I'm new to this. I assumed the Pigment plugin for Claude only builds new things and has nothing for looking at data I already have. Is that so?**

No, the plugin has a skill for exactly that. The Pigment plugin in the Claude marketplace includes analyzing-pigment-data, and the skill's description says: "Always use this skill when querying, exploring, or analyzing existing data in a Pigment workspace." Its coverage includes the analysis workflow, query formulation, data concepts, analysis patterns and ambiguity handling. Building is also part of what the plugin does, since it can create custom Pigment models, metrics and boards through natural language, but questions about data already in your workspace belong to analyzing-pigment-data.